**Q: Got an `rbac_role_id` from Claude Enterprise. How do I see what it lets people do?**

Call `GET /v1/organizations/rbac_roles/{rbac_role_id}/permissions` on the Admin API, which reads the permissions that the custom role grants:

```bash
curl "https://api.anthropic.com/v1/organizations/rbac_roles/{rbac_role_id}/permissions" \
  -H "x-api-key: $ANTHROPIC_API_KEY" \
  -H "anthropic-version: <API version>"
```

Two sibling endpoints cover the rest: `GET /v1/organizations/rbac_roles` lists your organization's custom roles, and `GET /v1/organizations/rbac_roles/{rbac_role_id}` reads a single one. All three accept an Enterprise Admin API key with the `read:members` scope, and a key with the read-only `read:org_audit` scope works too. These endpoints exist only for Claude Enterprise (claude.ai) organizations and are read-only; editing a role happens in claude.ai organization settings.